Brex, an integration in the Claude marketplace that connects Brex to Claude for automating a company's finances, describes its access as permission-based. In the listing's words, "Permission-based access ensures admin oversight while streamlining management." The claim has two parts: administrators keep oversight, and management is streamlined at the same time. The listing credits both outcomes to access being based on permissions.